# Decision guide: which request changes a Claude API telemetry destination?

An organization using the Claude API can register OpenTelemetry destinations, known as telemetry destinations. A destination has settings for the traces it receives, and an `include` or `exclude` destination also has a workspace list. The right request depends on what has to change.

**One workspace has to leave the list.** Use Remove a Telemetry Destination Workspace, which takes a single workspace off the destination's list: `DELETE /v1/organizations/telemetry_destinations/{destination_id}/workspaces/{workspace_id}`.

**One workspace has to join the list.** Use Add a Telemetry Destination Workspace, a `POST` to that same path. It adds a single workspace per request.

**The list should be rewritten as a whole.** Update the destination with `POST /v1/organizations/telemetry_destinations/{destination_id}`. An update can replace the entire list, whereas the add and remove endpoints handle one workspace at a time.

**The list is getting long.** Count the entries first. A list cannot hold more than 1,000 workspaces.

**Only some trace settings need new values.** Send an update and set them through the `TelemetryDestinationTracesParams` object, which carries the trace settings in create and update requests. Any field of that object left out of an update keeps the value already stored.

**The destination doesn't exist yet.** Create it with `POST /v1/organizations/telemetry_destinations`. Leaving out a `TelemetryDestinationTracesParams` field has a different effect here, since on create the omitted field takes its default.